For sustained use, the legacy Usage and Cost API supports one poll per minute. It accepts more frequent requests in short bursts, for example while a client downloads the pages of a paginated report. Dashboards that need frequent updates should cache the results they fetch and display those. The API, made up of `/v1/organizations/usage_report/messages` and `/v1/organizations/cost_report`, is supported for Claude Console organizations on Claude Platform.